The call to `wait` uses the same block type as any other tool call on the Messages API: `tool_use`, with its own `id` and `"name": "wait"`. In this async tools example with `claude-opus-5-6`, its `input` is empty, and a text block for the user shares the message:

```json
{ "role": "assistant", "content": [
  { "type": "text", "text": "The tests are running." },
  { "type": "tool_use", "id": "toolu_02", "name": "wait", "input": {} }
] }
```

The application answers that call itself, so the waiting happens on its side. The wait tool needs Claude Opus 4.8 or a newer model.